**Customer asking for a go-ahead on their storage bucket**

*A customer just emailed: "We'll create our bucket and encryption key today, then you connect them." We offer EFS on Claude Models on Google Cloud (Anthropic managed). Do I reply yes?*

Reply "not yet." On that platform, and on Claude Platform on AWS, a customer's own bucket and key for Enterprise Frontier Safeguards (EFS) are set up with steps that come from your Anthropic account team. You are the company offering EFS, so you request those steps, and you do it before the customer creates anything. That covers the key as well as the bucket. Tell the customer to hold off on both, contact the account team, and pass the work along once you have the steps.